A site reliability engineer swaps in renewed certificate files on a build machine, watches the open Claude Code session, and sees no reaction at all. He suspects the swap went wrong.

That silence is expected. Claude Code doesn't watch the mutual TLS (mTLS) client certificate and key files for changes, so nothing happens at the moment they are replaced. The new pair is presented at whichever of two points arrives first: the retry after a qualifying connection failure, such as a connection reset or TLS handshake error (v2.1.232 or later), or the next request after Claude Code applies settings.

His renewal job should also run early enough. The files at the paths in `CLAUDE_CODE_CLIENT_CERT` and `CLAUDE_CODE_CLIENT_KEY` need replacing before the current pair expires, so that Claude Code doesn't load an already-expired pair the next time it starts.